A head of engineering at an insurance company must choose between commissioning a separate AI agent for each department and investing in written know-how that teams can share. She looks for Anthropic's stated view.

Anthropic gave one in "Building agents with Agent Skills," dated January 22, 2026. It said it was converging on an architecture for general agents, with skills providing a paradigm for shipping and sharing new capabilities. Agent Skills are folders of instructions, scripts and resources that agents load on demand. In that architecture an agent loop reasons, a runtime executes, MCP servers connect to external tools and data, and skills guide.

Anthropic argued that the real value comes from a knowledge base built collectively: "capturing expertise, transferring it across teams, and making every agent more capable than the last." Following that argument, she would have each department record its repeated workflows as skills.